Bulk editing has finally launched, and Jonah remembers that a catalog manager at a furniture seller has been updating prices one item at a time. He wants to tell her in a way that reads as more than a generic announcement.

For sharing good news, such as a feature launch, milestone or recognition, the `/draft-response` skill in Anthropic's customer-support plugin lists four steps. The message leads with the positive outcome. It connects that outcome to the customer's specific goals or use case, which here is her price updates. It suggests next steps to capitalize on the good news, and it expresses genuine enthusiasm.

The skill's tone table labels good news and wins Celebratory, described as enthusiastic, warm, congratulatory and forward-looking. Its style rules still cap exclamation marks at one per email, if any.